An effective AI Fluency assignment resembles the way people really collaborate with AI, gives students chances to refine their work so that growth shows, and is open about assessing the process as well as the result. These three qualities are called authenticity, iteration and pedagogical transparency, and they are the key principles taught in "Designing assignments for AI Fluency," a lesson in Claude Academy's Teaching AI Fluency course.